Months ago a platform administrator capped which coding-tool version agency machines may run. After a Claude Desktop update, users on Claude for Government report that even plain conversations won't start.

The cap is `requiredMaximumVersion` in the device's Claude Code managed settings. Claude Desktop's agent helper contains the Claude Code that runs Chat, Cowork, and Code, and an app update can bring a version newer than the setting allows. Chat conversations, Cowork tasks, or Code sessions then fail with **Claude Code crashed**, **Claude Code couldn't start** (in Chat and Cowork from Claude Desktop 5.1231.0), or **Managed settings kept Claude Code from starting**.

The app's log confirms the cause: `main.log` says that Claude Code "is newer than the maximum version allowed by your organization". The administrator fixes it by raising or removing `requiredMaximumVersion` in the Claude Code managed settings on the device.